# Timeline: one row through Claude Code's `telemetry` mod

The `telemetry` mod is the built-in Claude Code plugin that turns analytics calls from built-in and official plugins into first-party rows. A row passes through these stages.

**1. The call.** A plugin uses one of two forms:

```js
$.telemetry.log({ event, props })
$.telemetry.mark({ feature, kind, reason?, props? })
```

The first queues one event as one row named `tengu_plugin_<event>`. The second marks one use of a feature the way the CLI's own feature events do, producing `tengu_feature_<kind>` with a `feature_name` and the mark's properties beside it.

**2. Queued.** Either call resolves as soon as its row is in the queue. Sending happens later.

**3. A batch comes due.** There are three triggers: a few seconds have passed since the first row was queued, a hundred rows are waiting (which sends at once), or the session ends.

**4. The switches are read.** Before every batch, the mod looks through `$.env` and `$.settings` for the conditions that turn the CLI's analytics off. A session that has moved to a third-party provider or a gateway since it began sends nothing more. If the switches cannot be read, nothing goes out.

**5. One POST.** The batch travels to the event-logging ingest under the session's own credential, which `$.session.authorize()` resolves afresh for each batch. A session with no first-party credential drops the batch.

**6. One retry.** A refusal by server error, timeout or rate limit earns a single further attempt. If the ingest still refuses, the batch is dropped.

Each outcome leaves one line in the debug log.